**New here. Where on the Claude Platform do I set up one model that farms tasks out to other models?**

Use multiagent orchestration in Claude Managed Agents. You configure an orchestrator agent, which plans the job, dispatches pieces and synthesizes the results, along with the subagents that it is allowed to call. Each agent gets its own model, so a more capable model can coordinate while lower-cost models handle the bulk.

One pairing Anthropic measured is Claude Opus 5.5 as the orchestrator with Claude Sonnet 5.5 subagents. The structure fits work that fans out across independent files, documents or cases, particularly when there is more of it than a single context window holds.